Every Monday, an executive assistant digs through long email chains, hunts for the right document, and tries to find a meeting time that works for six people. His whole office runs on Google's apps.

Three plugins in the Claude Marketplace, which connect apps to Claude, split this work between them. The Gmail plugin drafts replies, summarizes threads and searches the inbox, so it handles the long chains. The Google Drive plugin searches, reads and uploads files, which covers the hunt for documents. The Google Calendar plugin manages schedules and coordinates meetings. All three appear among the marketplace's "Most popular" plugins, and he can find each one in the "Add plugins" part of claude.com/marketplace.